Creating a folder for Zoom Rooms digital signage content takes one `POST` call, and three more calls get, update or delete a folder by its `{folderId}`. That makes four folder operations in the endpoint inventory of the partner-built Zoom plugin in anthropics/knowledge-work-plugins, which mirrors the Zoom API Hub OpenAPI document. They belong to the Zoom Rooms Content tag and start with `/rooms/content/digital_signage/folders`.

```
POST   /rooms/content/digital_signage/folders              Addadigitalsignagecontentfolder
GET    /rooms/content/digital_signage/folders/{folderId}   Getdigitalsignagecontentfolderdetails
PATCH  /rooms/content/digital_signage/folders/{folderId}   Updateadigitalsignagecontentfolder
DELETE /rooms/content/digital_signage/folders/{folderId}   Deleteadigitalsignagecontentfolder
```